An eligibility list in the Claude API's beta User Profiles API comes in versions, and a platform can see those versions from the newest to the oldest, provided Anthropic has approved the platform for this. The caller picks the list by sending `policy` with the request:

```
GET /v1/user_profiles/eligibility_lists
```

The name of this endpoint is List Eligibility Lists.